**Rejections right after shortening the history**

A wedding-planning assistant holds very long conversations and occasionally asks the Claude API to condense them. Its idle timer always replays "whatever was sent last." Most replays work, but those following a condensing call are rejected.

Two features collide here. Compaction on demand is requested with the top-level `compaction` parameter. The replay is a keep-alive request, the previous call re-sent with `max_tokens: 0` to refresh the 5-minute prompt cache, which discounts a request's repeated prefix. The API rejects any `max_tokens: 0` request carrying top-level `compaction`, so a compaction request cannot serve as a keep-alive.

The timer needs a check before replaying. With jq, this prints `true` for a saved request that must not be re-sent:

```bash
jq 'has("compaction")' last_request.json
```